**Q: I switched to the New Look design in Claude Code for VS Code and the message times vanished. Were timestamps removed?**

They weren't removed. With the **New Look** setting (`claudeCode.newLook`, which changes the design of the chat panel and sessions list) turned on, most timestamps appear when you hover rather than all the time.

Timestamps in the Claude Code VS Code extension are governed by `claudeCode.showMessageTimestamps`, which shows when each message was sent. Its default is `true`, and it requires extension v2.1.284 or later. If hovering over messages reveals nothing, search VS Code's settings for `claudeCode.showMessageTimestamps` and confirm that it's checked.